A `pdf/` directory illustrates how a complete Agent Skill might be laid out. `SKILL.md` holds the main instructions and is loaded when the Skill is triggered. `FORMS.md` (a form-filling guide), `reference.md` (an API reference) and `examples.md` (usage examples) are loaded as needed. The `scripts/` folder has `analyze_form.py`, a utility script that is run and not loaded into Claude's context, along with `fill_form.py` for form filling and `validate.py` for validation.

```
pdf/
  SKILL.md
  FORMS.md
  reference.md
  examples.md
  scripts/
    analyze_form.py
    fill_form.py
    validate.py
```